# Where the kernel boundary sits when you isolate an agent

Claude Code and applications built on the Agent SDK generate their actions from context, so content they process can steer them. This is called prompt injection: instructions embedded in a file, webpage or user input influence what the agent does. Isolation technologies differ largely in how much of the host kernel such an agent can touch.

**Standard containers.** A container shares the host kernel. A system call made inside it travels straight to the kernel that runs the host, which means a kernel vulnerability could allow container escape.

**gVisor.** gVisor catches system calls in userspace before they get to the host kernel. Its own compatibility layer answers most of them without involving the real kernel. If an agent ran malicious code, perhaps because of prompt injection, that code could attempt kernel exploits from inside the container. Under gVisor it would first have to break the userspace implementation, and its access to the real kernel would be limited, so the attack surface is much smaller.

**Virtual machines.** A VM uses CPU virtualization extensions to provide hardware-level isolation. Every VM has a kernel of its own, so a flaw in the guest kernel doesn't directly compromise the host. That doesn't make a VM automatically more secure than an alternative such as gVisor, because its security depends heavily on the hypervisor and on the device emulation code.

**Firecracker.** Firecracker is designed for lightweight microVM isolation. It strips out unnecessary device emulation to reduce attack surface, can boot a VM in under 125ms, and adds less than 5 MiB of memory overhead.

In each arrangement, Claude Code or the Agent SDK application runs inside the boundary, and the controls restrict what it can reach from there.